Amara adapted the Python research agent from the Claude Cookbook on context engineering (March 20, 2026) to compare garden suppliers. On Monday it logged several findings. On Tuesday a new run began with none of them.

That is how the example's custom `record_finding` tool works. It appends to a list that exists for one session:

```python
if name == "record_finding":
    finding = tool_input.get("finding", "")
    notes.append(finding)
    return f"Finding #{len(notes)} recorded (session-local)."
```

The tool's description says so: "Findings are held for the duration of this session only; they are not persisted across sessions."

Persistence across sessions is the job of the Claude API memory tool, declared as `{"type": "memory_20250818", "name": "memory"}` with no beta header. Amara implements the storage backend, and in the example she passes it as `memory_handler` to `run_research_session`, which then adds the memory tool to the agent's tool list.